**`redacted_at` on a Bedrock memory version**

`redacted_at` is the field that shows whether a memory version was redacted in the beta Claude API on Amazon Bedrock. A memory version is one entry in a memory's change history. Retrieving a redacted version through the Retrieve a Memory Version endpoint succeeds, and the returned object has four fields set to `null`: `content`, `path`, `content_size_bytes`, and `content_sha256`. Code that needs to know whether a version was redacted should check `redacted_at`.